`ContentBlock` is the element type of `response.Content` when `client.Messages.Create` returns a Claude response in the Anthropic C# SDK. It is a union wrapper, meaning that it holds one of several variant types. Its `.Value` property unwraps the variant object, and LINQ's `OfType<T>` then keeps only the wanted type. Swapping `TextBlock` for `ThinkingBlock` selects the thinking blocks instead.

```csharp
foreach (var text in response.Content.Select(b => b.Value).OfType<TextBlock>())
{
    Console.WriteLine(text.Text);
}
```